`test-util`, an optional Cargo feature of the `anthropic` crate, supplies a mock client for testing code built on the beta Anthropic Rust SDK. You queue responses on the mock and then check the requests it recorded. Enable it with `cargo add anthropic --features test-util`.

```rust
use anthropic::{
    transport::mock::MockHttpClient,
    types::messages::{Message, MessageCreateParams, MessageParam, Model},
};

#[tokio::main]
async fn main() -> anthropic::Result<()> {
    let api = MockHttpClient::new();
    api.push_message(Message::mock("Hi!"));

    let question = MessageParam::user("Hello, Claude");
    let params = MessageCreateParams::builder()
        .model(Model::ClaudeOpus5_6)
        .max_tokens(1024)
        .messages([question])
        .build();
    let message = api.client().messages().create(params).await?;

    assert_eq!(message.text(), "Hi!");
    assert_eq!(api.last_request().json()["max_tokens"], 1024);
    Ok(())
}
```